**Q: We rebuilt a server and its host key changed. I've got `StrictHostKeyChecking no` in the entry, so Claude Desktop should just connect, shouldn't it?**

Not with the device's OpenSSH client. For an SSH remote session over that client, Claude Desktop refuses a host key that doesn't match the recorded one, and the value of `StrictHostKeyChecking` in the host's entry has no effect on that refusal. The exception is some other SSH setting that applies to the host and switches the check off. An example is `NoHostAuthenticationForLocalhost yes` for a host on a loopback address. For your rebuilt server, the refusal comes from the mismatch between the new key and the recorded one, so the key on record has to be the one that the server now presents.